A second-year student notices that her draft client letters sound generic and ignore the clinic's filing conventions. She asks her professor why.

The cause may lie in setup. In Anthropic's legal-clinic plugin, from the claude-for-legal GitHub repository, five commands all read the configuration written by the professor's one-time setup, the `cold-start-interview` skill: `/ramp`, `/client-intake`, `/draft`, `/client-letter` and `/status`.

The skill's own reasoning is that a generic configuration hands students generic output, meaning a default supervision model, default filing conventions and a generic client-letter tone. The first week of a semester then goes to correcting what the tool assumed about the clinic. "The more specific the answers, the less a new student has to unlearn," it says.

The remedy belongs to the supervising professor, since students run `/ramp` and not setup: give the interview the clinic's practice areas, supervision style and local formatting.